**`statusMessage` on an MCP `Task`**

`statusMessage` is an optional string on the `Task` object in the Model Context Protocol Tasks extension (SEP-2663, created 2026-04-27). It describes the current task state and can add context to any status. Non-normative examples are progress for `working`, the blocked work for `input_required`, reasons for `cancelled`, summaries for `completed`, and error details for `failed`. It MAY be exposed to the end user or the model. The current specification is authoritative over SEP-2663, a historical record.

```typescript
statusMessage?: string;
```